An organization on Claude Platform might want a script that sets up a new workspace, manages the people in it, shows the existing ones and later archives it. Each of those steps is possible programmatically. Claude Platform exposes workspace create, list and archive operations via API, together with workspace member management, under its organization management features.